After renewing a publisher's Claude credentials, the back end of a manuscript editing tool saves only the new access token. It keeps the old renewal token on file and leaves a running agent on its earlier credential. Minutes later the agent's calls stop working.

The refresh response in Linked billing, part of the Claude Platform OAuth beta, replaces both halves of the pair. The call to `https://auth.claude.com/v1/oauth/token` returns a new `access_token` and a new `refresh_token`. Their lifetimes, in seconds, are in `expires_in` and `refresh_token_expires_in`. The new refresh token replaces the one that was sent, and the earlier access token stops working within a few minutes, which is what halted the agent.

The back end should save both tokens with expiry times computed from those two fields, discard the old refresh token, and then switch the agent to the new access token.